The message ``all content must be type `text` if `is_error` is true`` enforces a limit on failed tool results in the Claude Messages API. It covers a `tool_result` with `is_error: true` and also one with `status: "failed"`, the value that async tools use for a failure. Such a result may hold only text in `content`, so an image or any other block type produces this 400 `invalid_request_error`. Resend the result with text alone:

```json
{
  "type": "tool_result",
  "tool_use_id": "<id of the tool_use block>",
  "status": "failed",
  "content": "The chart could not be drawn: the data set was empty."
}
```